# Questions and answers about living with Claude connectors

**What is a connector?**
It's a link between Claude and an outside app or service, such as your documents or your calendar, that lets Claude find information and take actions there.

**Will my connectors work on my phone?**
The Claude mobile app supports remote connectors. Most connectors are of that kind: remote services that you sign in to.

**What is a local connector, and where does it run?**
A local connector is a desktop extension packaged as an MCP Bundle (MCPB). It runs on your computer in the Claude desktop app, which supports these extensions alongside remote connectors.

**What do the web app and Cowork support?**
On the web, claude.ai handles remote connectors, among them MCP Apps that show interactive content inside the conversation. Cowork works with connectors and with plugins.

**Where do I manage a connector I've added?**
Go to claude.ai/customize/connectors/yours and select it. The page that opens is where you set tool permissions, disconnect the connector, or remove it.

**Why does a connector's row say Reconnect?**
That label appears when Claude has lost access to the service. Selecting it and signing in again is the fix.

**How do I take a connector off my account?**
On the connector's page, open the three-dot menu and choose **Remove**.

**Who removes a connector for a whole organization?**
On Team and Enterprise plans, an Owner does it from **Organization settings > Connectors**.